Tomasz is writing a chat notification that announces when the company's default design system in Claude changes. The record he reads holds two artifact IDs, and his first draft names the wrong one as the new default.

The record is the `claude_artifact_type_default_updated` activity from the Compliance API's `GET /v1/compliance/activities`, written when an organization's default artifact for an artifact type is set or cleared. The two IDs have different jobs:

- `claude_artifact_id` is the tagged ID of the artifact that was made the default, or of the one that was the default until it was cleared.
- `type_claude_artifact_id` is the tagged ID of the published artifact that defines the template whose default changed, for example the design-system template.

His message should name `claude_artifact_id` and check `action`: `"set"` means it became the default, and `"cleared"` means it stopped being the default. Neither artifact is modified.